Fourteen teachers have volunteered to try an unreleased lesson-planning site, which lets people log in with their Claude accounts. The developer begins entering their email addresses in the Claude Console and can't fit them all.

A new Sign in with Claude OAuth app starts in testing, a state in which only its test users can sign in, and the **Test users** list holds up to 10 people. The person who created the app is already a test user.

Pick the testers who fit, then add them on the app's **Settings** tab: enter each Claude account email address, click **Add**, and click **Save changes**. To admit the remaining teachers and any other Claude user, publish the app with **Submit for review**. Once the status reads **Active**, any Claude user can sign in. Sign in with Claude is a beta feature.